A central Claude Code configuration can reach a developer by one of two routes. It can be placed on the device itself, through an MDM (mobile device management) configuration profile, macOS managed preferences, a Windows registry policy or a managed settings file. That route is named endpoint-managed settings. Alternatively, Claude Code can fetch it from Anthropic's servers, a route named server-managed settings that Claude for Teams and Claude for Enterprise customers can use.